The order of precedence in Claude Tag decides which credential is sent when several match one of Claude's requests: the one that comes first wins. If the matching credentials are at the same level, you can't choose which is sent. A separate overlap occurs when a credential and an allow entry both match. The request can then lose its credential in some channels, so don't add an allow entry for the same requests. The Claude Tag API (beta, Claude Enterprise only) accepts these overlaps.